**What exactly is Maryland Community Compass, and does it cost anything?**

Maryland Community Compass is the State of Maryland's neighborhood development data platform, and it is free. It brings data insights, funding resources, and support together in one place, with the aim of fostering thriving businesses and communities across the whole state. The platform has a listing in the Claude marketplace, under the tagline "Maryland's neighborhood development data platform," and you can add it to Claude from that listing. Once it is added, Claude can draw on it to answer questions about places in Maryland.